An analytics consultancy keeps a shared package of data-warehouse credentials and plugins for Claude. With manual edits locked, a project lead can't attach it to her channel, yet an admin attaches it to the Slack defaults without trouble. The developer needs a rule to explain this.

The package is a Claude Tag Bundle, and the lock is Claude Tag read-only mode (Claude Tag API, beta, Claude Enterprise organizations only). For any Bundle other than the on-call Bundle or a channel's own Bundle, the mode works like this:

- Attaching or detaching it on a channel, group direct message, or workspace is refused.
- Deleting it while it is attached to one of those three is refused.
- Attaching or detaching it anywhere else, such as on the Slack defaults, is allowed.

The on-call Bundle and a channel's own Bundle are exempt: people can attach, detach, and delete them wherever they're attached.